My Marketplace Apps is a user role in Exchange Online that people need in order to install Claude for Outlook for themselves. Microsoft enables it for everyone by default. Because the role starts out in place, the question for an organization is whether it has been removed.